Matillion, a data integration company, chose Claude after 18 months of testing across multiple model providers. Its evaluation framework measured three capabilities: understanding proprietary domain-specific languages, multi-step reasoning for complex data operations, and reliable tool-calling decisions. In Matillion's own testing, as Anthropic's case study reports it, Claude consistently outperformed the other models across all metrics. The case study does not name the Claude versions tested.